To examine the thinking behind an explanation from Claude, trace whether its reasoning is logical, look for places where the analysis or thinking process skips something, and check that the links it draws between concepts are appropriate. These three checks address how Claude reached its explanation. Claude Academy's AI Fluency Framework Foundations course files them under Process Discernment, one of the three types of Discernment in the AI Fluency framework.